**Briefing: The Three Zoom REST API Documents to Read First**

The Zoom plugin for Claude ships a reference skill, `build-zoom-rest-api-app`, that singles out three of its documents as the most critical. Each carries a label that explains its rank.

**1. API architecture, the foundation.** `concepts/api-architecture.md` holds what the skill calls essential knowledge before making any API call. It covers base URLs and regional endpoints, the rules for the `me` keyword (which differ per app type), Meeting ID versus UUID, ISO 8601 time formats in UTC versus local time, and download URL authentication. One concrete rule from this area concerns encoding: any meeting UUID that begins with `/`, or has `//` inside it, has to be double-encoded.

**2. Rate limiting, the most common production issue.** `concepts/rate-limiting-strategy.md` deals with limits that, per the skill, apply to the account and are shared by all of its apps. Requests are grouped as Light, Medium or Heavy. A Free account is allowed 4, 2 and 1 per second in those categories. Pro raises the figures to 30, 20 and 10 per second, and Business+ to 80, 60 and 40 per second.

**3. Meeting lifecycle, the most common task.** `examples/meeting-lifecycle.md` shows complete CRUD (create, read, update, delete) with webhook integration. The skill describes it as "the pattern most developers need first."